Vibecode is a platform that teaches people how to design, build, and publish production-ready apps entirely from their phone. Users work through natural conversation with Claude, Anthropic's AI model, and do not write a single line of code. Anthropic published a Claude Platform customer case study about the company, titled "Vibecode accelerates mobile app development with Claude."